A newspaper's developer is labeling each route by which reporters get material to Claude as "screened" or "not screened". Chat attachments on claude.ai go to her server, and she is tempted to mark the rest the same way.

Her server receives file checks, an Inference hooks feature in beta for Claude Enterprise that lets an organization's AI security server allow or deny claude.ai uploads. These routes aren't checked, or aren't always checked:

- The Files API
- Cloud sessions, including a chat that continues as one
- Claude Tag and Claude in Chrome
- Files that Claude moves from a linked computer
- Files from Slack, Microsoft Teams, Discord or email
- Meeting content

All of them belong in the "not screened" column, even if an occasional one appears in her log. A reporter's chat needs a footnote as well, since it can continue as a cloud session.